Teams that had integrated with beta versions of certain Claude Platform features were told their integrations would continue to function during migration. Anthropic made this statement when it moved three features to general availability: computer use, for agents that operate software from screenshots; the Skills API, for uploading and versioning skills; and the Files API, for storing documents that agents read and write.